January 6, 2027 is the date Anthropic gave for a change of default in Claude Data that affects most organizations on Claude Enterprise. On that day, the feature that lets a data team approve official queries for reuse in new dashboards, with a badge on any chart built from them, turns on by default for those organizations. That feature is certified queries, which Team plans have on by default.